Kenji is writing his first Zoom bot for a bookshop's staff. Colleagues will either write to it directly or type a command beginning with a slash, and he wonders which incoming notice his server should watch for in each case.

One webhook event covers both, according to the Team Chat skill of the partner-built Zoom plugin in Anthropic's knowledge-work-plugins repository. The Zoom Chatbot API fires `bot_notification` when a user messages the bot or uses a slash command. The skill names it as the event for processing commands and for integrating an LLM, because it carries the user's input in `payload.cmd`.

His webhook handler therefore needs a case for this event, which begins by reading the payload as the skill's example does:

```javascript
case 'bot_notification': {
  const { toJid, cmd, accountId } = payload;
```

From there, the bot processes `cmd` and replies using `toJid` and `accountId`.